The inbox-manager skill in Anthropic's Small Business plugin gives Claude the rule "Never send before the answer." The answer in question is the owner's response to the approval prompt, the question at the end of the email digest that asks whether to send all drafts or review them one at a time. The skill reasons that drafting is automatic because it saves the hour. Sending is not automatic, since every reply carries the owner's name and becomes a commitment they will be held to.